A mobile developer watches Claude Code read five files and attempt a fix, and the fix fails. His instinct is to type "that didn't work, try X instead."

Anthropic's April 15, 2026 session management guide says that rewinding is often the better approach to correction. Rewinding, done by double-tapping Esc or running `/rewind`, jumps back to an earlier message and drops the later ones from the context. The better move for him may be to rewind to just after the file reads and re-prompt with what he learned from the failure. The guide's example prompt is:

```
Don't use approach A, the foo module doesn't expose that—go straight to B.
```

The reason is what ends up in context. The useful file reads are kept, the failed attempt is dropped, and the lesson from that attempt arrives in the new prompt.